`MessageCreateParams.builder()` assembles a request in Anthropic's Java SDK, and `client.messages().create(params)` sends it through an `AnthropicClient` built with a `BedrockBackend` for Amazon Bedrock.

```java
MessageCreateParams params = MessageCreateParams.builder()
    .model("us.anthropic.claude-opus-4-6-v1")
    .maxTokens(1024)
    .addUserMessage("Hello!")
    .build();

client.messages().create(params).content().stream()
    .flatMap(block -> block.text().stream())
    .forEach(textBlock -> IO.println(textBlock.text()));
```

Models numbered 4.6 or lower, like this one, don't support API version `2026-10-21` on Bedrock. The latest SDK sends that version by default, which can cause a 400 error, so pin the last major SDK version before it.